`CronList` is the Claude Code tool that reports which cron jobs are currently scheduled. In the TypeScript Agent SDK (`@anthropic-ai/claude-agent-sdk`), its input type has no fields at all:

```typescript
type CronListInput = {};
```

The listing covers two kinds of job. Durable jobs are the ones stored in `.claude/scheduled_tasks.json`, and session-only jobs are the ones that belong to the current session. A cron job here means a prompt set to run on a cron schedule with the `CronCreate` tool.